**TRES Finance changes that call for a warning**

Some TRES Finance settings have far-reaching effects. All automatic data processing stops with `disableAutoCommit`, and a platform's data pipeline is fully disabled by `commitStrategy: SKIP_ALL`. Cost basis is turned off entirely by `skipCostBasis`, short positions in cost basis are enabled by `allowShort`, and org-wide recalculations can follow a mid-period change of `costBasisStrategy`. A structural, hard-to-reverse change comes with `enableMultiEntity`. These six make up the high-risk list for which Claude is told to add a warning by the `tres-settings-management` skill in the TRES Finance plugin for Claude Code.